Events of all types can dry up at an endpoint for as long as one particular key is broken, and the alert about the broken key can vanish with them. On the Claude API, organization webhooks (beta) carry this risk when the endpoint's signing secret, name, or description is encrypted by the failing key. The key in question is the default workspace's encryption key, and the alert you might never see is its own `external_key.failed`.